Sanity checks, abandoned dead ends and unused remarks pile up while a proof is being discovered, and they confirm things without helping a reader understand. Anthropic's math-olympiad skill has a fresh subagent delete such steps from the verified proof. A paragraph goes whenever the argument still holds together in the reader's head without it. Within the skill's Presentation Pass Prompt, this instruction appears as the question headed "What to cut".